A platform engineer reviews a teammate's pull request. It adds a tool that returns a collection of items and accepts no identifier as input. She asks what keeps it from returning results tied to agents outside the permitted list.

In the Managed Agents MCP server (TypeScript) quickstart from anthropics/claude-quickstarts, the answer is the tool's own code. Tools are registered in `src/tools.ts` with one of three scopes, `"agent"`, `"session"` or `"listing"`, and the scope is what runs the `ALLOWED_AGENT_IDS` check. A tool with the `"listing"` scope takes no ID, so it has to filter its own results.

The project's CLAUDE.md names `listAgents` as the model to follow. The reviewer should confirm that the new tool filters what it returns the way `listAgents` does.